A hotel booking assistant streams its tool calls so that guests see progress right away, and its developer has hand-written checks in every handler for a missing check-in date. The Claude TypeScript SDK's tool runner, the helper that loops over model turns and executes tools, can do that checking. Define the tool with `betaZodTool` from `@anthropic-ai/sdk/helpers/beta/zod`, and the runner validates each input against the Zod schema before it calls `run`.

Validation matters with eager input streaming, where tool input arrives as it is generated. The SDK's parser is tolerant, and the schema catches missing or mistyped fields that the parser let through.

```typescript
const findRoom = betaZodTool({
  name: "find_room",
  description: "Find a room for a check-in date",
  inputSchema: z.object({ checkIn: z.string() }),
  run: async ({ checkIn }) => `Room 12 is free on ${checkIn}`,
  eager_input_streaming: true, // option form: @anthropic-ai/sdk 0.136.0+
});
```